**Worked example: a chat assistant that rewrites its system prompt**

A chat assistant on Claude Opus 5.5 regenerates its `system` prompt whenever a user picks a new tone. The team is moving it to Claude Opus 5.6, whose prefix check rejects a returned thinking block by default if the prompt, tools or messages before it changed.

**New conversations.** The team stops touching `system`. Its platform supports messages with `role: "system"`, so each tone change is appended as one. The check passes and prompt cache hits are retained. A team on Claude Opus 4.7, 4.6, 4.5, 4.1 or Claude Sonnet 5 would have to time this change with the switch, because those models lack support for such messages.

**Open conversations.** Some already contain a rewritten prompt that would fail. These can either finish on Claude Opus 5.5 without the migration changes, or move over with the failing blocks dropped. For the ones it moves, the team sends `anthropic-beta: thinking-binding-controls-2026-08-01` on all remaining Messages API requests and puts `block_binding` next to its `display` setting, which returns summaries of thinking content:

```json
{
  "thinking": {
    "type": "adaptive",
    "display": "summarized",
    "block_binding": { "prefix_mismatch_behavior": "drop_block" }
  }
}
```

Those requests go through without the reasoning from the discarded blocks. Because dropping can increase output tokens, the team uses the setting only as a stopgap for these conversations.

**Batch replays.** The team also processes conversations with Message Batches. On Claude Opus 5.6, an item failing the check returns no error by default, and the API can drop the offending blocks, so the team doesn't read a clean batch as proof that its edits are gone.